Getting clients from concept to production faster is the benefit one partner expects from combining Anthropic's commerce agent blueprint with its own deep expertise in retail and consumer goods. That partner is Accenture. In Anthropic's article "Building commerce agents with Claude," Accenture describes the blueprint, which supplies reference shopping and merchant agents built on Claude, as a proven starting point that can help organizations deploy sooner.